**`allowed_callers`: prefer one value per tool**

`allowed_callers`, the Claude API tool definition field that names the contexts able to call a tool, works best with a single value. For each tool, choose `["direct"]` for traditional calls or `["code_execution_20260120"]` for programmatic tool calling, where Claude calls the tool from code in a container (code execution version `code_execution_20260120` or later). Enabling both is valid, but one value gives supported models such as `claude-opus-5-6` clearer guidance on how best to use the tool.

```json
"allowed_callers": ["code_execution_20260120"]
```